Four fields identify each sample plugin in the templates of Anthropic's create-cowork-plugin skill (cowork-plugin-management plugin, knowledge-work-plugins repository): a name, a version of `"0.1.0"`, a description and an author object holding a name. Only the full-featured sample has a fifth, a `keywords` array of `["engineering", "workflow", "tickets", "standup"]`. These fields live in the manifest, `plugin.json`. The minimal sample shows the four-field form:

```json
{
  "name": "meeting-notes",
  "version": "0.1.0",
  "description": "Generate structured meeting notes from transcripts",
  "author": {
    "name": "User"
  }
}
```